**Forum thread: "Can we point our existing Claude workspace at our own KMS key?"**

**Question.** We have used one Claude Platform workspace for months, and another department is on Claude Enterprise. Can we bring our own AWS KMS key, and should we just use the workspace we have?

**Accepted answer.** The feature you want is customer-managed encryption keys (CMEK). You create a key in AWS KMS, give Anthropic access to it, and put it to use in Claude Platform or Claude Enterprise.

On the workspace, a new one is the better choice. What your current workspace already holds stays under Anthropic's key. Old or new, the workspace must be one that retains data.

Your Claude Enterprise colleagues have different homework. Certain features turn off or change under CMEK, and they should learn which ones before starting.

**Follow-up.** Can we stop the key from being usable by every workspace?

**Reply.** Yes. The standard key policy has three statements, and you can adapt it by listing the compartment IDs of the workspaces that the key should be limited to. Be careful about timing: if you swap the policy on a key that is already protecting Claude data, the new policy needs one more statement.

**Follow-up.** Is there a faster way to get going than doing it all by hand?

**Reply.** Claude Code can set the feature up for you. Type this:

```text
/claude-api help me configure a customer-managed encryption key with AWS KMS
```